**Check the organization before linking a bucket**

Confirm which Anthropic organization you are acting in before a workspace first uses your Google Cloud Storage bucket. In the Claude Console, look at the current organization. With the Admin API, verify who owns the key or token. The check matters because the first use locks two things: other Anthropic organizations lose the ability to use that bucket for customer-owned storage, and Anthropic's record of the bucket can no longer be deleted. Saving or creating a workspace with the bucket selected triggers the lock, as does a successful attach. That record is the storage destination, or External Storage, in the Enterprise Frontier Safeguards beta.